To show Claude one region of a Mac's screen, a user double-taps the Option key (the default shortcut, once turned on), then clicks and drags across the area they want. The resulting image is added to their message as an attachment. The cue for this step is the prompt beside the cursor reading "Drag to take a screenshot," part of quick entry in Claude Desktop on macOS 12 or later. Screen recording permission must be granted.